Today, anyone adding a film-diary connector in Claude needs an account from the diary's website first. Its developer wants newcomers to go from no account to connected in one pass.

Signing in with Claude, a Beta Service on Claude Platform, supports that path. It begins when a person adds the connector, either from its listing or from a suggestion in a chat. Claude shows a dialog box offering **Continue with Claude**. Next, the connector's authorization server, the part that handles the connector's login, signs the person in with Claude and creates their diary account. The person lands back in Claude with the connector connected.

The dialog box stays off for the listing until the developer asks Anthropic to turn it on, and some people never see it, such as Claude Enterprise organization members and people on the Claude mobile apps.